**Q: `/ship` in Claude Code printed "Not in the commit:" and listed my `CLAUDE.md`. I do want that file in the pull request. What now?**

Add it yourself. `/ship` opens a pull request for your change, and `Not in the commit:` is followed by a file that didn't go into the commit, such as `CLAUDE.md` or a GitHub Actions workflow. Wait until the pull request is open, then commit the file on the pull request's branch. After that, push from your shell, putting the name of that branch in place of `<branch>`:

```shell
git push origin <branch>
```